Henrik's reporting tool keeps finished reports on his server. In his MCP App, an interactive UI that renders in Claude, he hoped to pass along only a pointer to each report and let Claude fetch it. Every attempt to save one is refused.

He was sending `resource_link` items in the `contents` of `app.downloadFile`, the method in `@modelcontextprotocol/ext-apps` 1.1.2 or later that saves files to a user's device. Claude doesn't fetch those links for the view, which is one rendered instance of the app's UI. A request made only of `resource_link` items is refused, and Claude can also refuse a request that mixes them with files. Henrik omits the links entirely. He puts each report's data and name inside `contents` as a `type: "resource"` item, with text in `text` or standard base64 binary data in `blob`, and a `uri` such as `file:///report.csv`.